**The HubSpot plugin and the Claude Tag HubSpot connector**

The HubSpot plugin, available from Anthropic's plugin marketplace, is the companion to the HubSpot connector in Claude Tag. The connector gives Claude access to HubSpot's HTTP API with its own credential, and the plugin supplies the knowledge of how to call that API. An admin setting up the connector should pair it with this plugin.